**Q: Why bother with MCP Tasks at all? My server could just hold the request open until the job finishes and then reply.**

It could, but blocking occupies a connection for the whole length of the operation, and that connection may not last. Many clients enforce timeouts, and so do many transport intermediaries that sit between client and server. Those limits make blocking impractical once the work runs beyond a few seconds.

MCP Tasks, the Model Context Protocol extension for asynchronous execution, removes the need for a long-lived connection. The server answers with a task handle instead of the final result, and the client checks back on that task with `tasks/get` calls until it finishes.